**How to start using the OneSignal plugin in Claude Code**

*Step 1: Gather the prerequisites.* The plugin's marketplace listing asks for four things: a free OneSignal account, your App ID, a REST API key set as an environment variable, and Python 3.7 or newer.

*Step 2: Install the plugin.* You do not have to invoke its skills by name. According to the listing, you describe what you want and Claude picks the right skill.

*Step 3: Make a request in plain language.* The listing suggests these prompts:

- "Set up OneSignal in this app"
- "Add push notifications to my Expo app"
- "Upload my APNs .p8 key to OneSignal"
- "Why isn't my Android push delivering?"
- "Send me a test notification and confirm it arrived"

*Step 4: Let the setup skill run.* Asking "set up OneSignal" starts setup, the first of the plugin's skills. It works out which platform or framework your project uses, guides you through uploading push credentials, and installs and configures the OneSignal SDK. It also adds a verification helper that is debug-only.

*Step 5: Sign in when prompted.* The plugin comes with the OneSignal MCP (Model Context Protocol) server, a connection through which Claude can look up users, check delivery stats and send test messages directly. The first time Claude uses this server, you sign in through your browser. That sign-in happens once.